A high school history teacher notices that on Monday she told Claude to write quiz questions in five short-answer items, in a friendly voice for fifteen-year-olds, modeled on a quiz she liked. On Thursday she typed nearly the same instructions again for a different unit.

That repetition is the signal for a Claude Skill, a saved approach that Claude loads automatically when a matching task appears. A good candidate is a task the user has already explained to Claude more than once. Catching yourself naming the same format, tone and example for the same task twice is the cue to package those three things into a skill.

She can describe the quiz task to Claude and let it build the skill file. Skills are available on Free, Pro, Max, Ultra, Team and Enterprise plans, provided Code execution and file creation is turned on.